**Q: Where's the parameter for choosing how Claude thinks during compaction? I can't find one.**

There isn't a separate one. Compaction in the Claude API makes a summary call, and that call runs with the `thinking` configuration of the request it belongs to. This holds for both forms: the `compaction` field (compaction on demand) and a `compact_20260112` edit (compaction at a token threshold).

The summary call also stays within the request's `max_tokens`. Since that limit counts thinking and text together, choose a value with enough room for the summary call's thinking as well as its text. To alter how the summary call thinks, change the request's own `thinking`.